**Claude Models on Google Cloud and Microsoft Foundry**

Claude Models on Google Cloud is operated by either Anthropic or Google, and it is billed through Google Cloud. Microsoft Foundry provides Claude on Azure-native endpoints, with billing through the Azure Marketplace. Both offerings let a customer use Claude on their cloud while keeping the account and billing they already have.